**We run Claude Sonnet 4.6 with a thinking budget in PHP. Is that safe to carry over when we move to Sonnet 5?**

No. The thinking budget, a fixed token allowance written as `['type' => 'enabled', 'budgetTokens' => N]` in the Anthropic PHP SDK, is already deprecated on Claude Sonnet 4.6 and Claude Opus 4.6. On Sonnet 5 and later it has been removed, so a request that sends it gets a 400 error. The same removal applies to Opus 4.7 and later and to Fable / Mythos 5/5.1/5.2.

Replace the budget with adaptive thinking, where Claude decides when and how much to think:

```php
thinking: ['type' => 'adaptive'],
```

Adaptive is the recommended mode for Claude 4.6+ models, so you can make this change on Sonnet 4.6 before the upgrade.